Every request to `claude-fable-5-2` on the Claude API can fail with a 400 `invalid_request_error` even when the code is correct, if the organization or workspace keeps the zero data retention arrangement under which it ran Claude Opus 5.5. Avoiding that comes first in the migration: turn on 30-day retention for the workspace, or ask the Anthropic account team to confirm eligibility. The arrangement in question is called Legacy ZDR.